`permissions.disableBypassPermissionsMode` is the Claude Code setting that turns off bypassPermissions mode, one of the permission modes. The key is not reserved for administrators: its scope is any settings file. It can therefore be placed in user settings at `~/.claude/settings.json`, project settings at `.claude/settings.json`, local settings at `.claude/settings.local.json`, or the managed settings that an organization deploys.